**One null or an object full of nulls?**

For an absent nested object, the beta Access Transparency transparency log (Claude Compliance API) expects a single `null`. Expanding it into an object of `null` members is the mistake to avoid:

```text
correct:   "resource_details":null
incorrect: "resource_details":{"id":null,"parent":null,"type":null}
```

The case is common, because many access events have no resource details. A served `null` is handled like an omission. If the object is present, it keeps exactly its documented keys, with `email_address` and `parent` always `null` and a missing `parent` filled in as `null`. The two objects governed by this rule are `actor` and `resource_details`.